Who pays for the translation widget? Two departments at a logistics software firm share it, and each believes the Claude API charges land on the other's budget.

A single request settles the dispute. The `anthropic-workspace-id` header on a Claude API response names the workspace, the organization's subdivision for a team or project, that the credential resolved to. That is the workspace whose usage, cost, and rate limits the request counted toward.

To connect the request to reported numbers, take the header's `wrkspc_` value and look for it in the `workspace_id` field of Usage and Cost Analytics API rows. The match also works when the widget runs in the default workspace, because those rows carry the default workspace's own ID. Reports from the legacy Usage and Cost API differ: they show `null` as the `workspace_id` for the default workspace.